Suppose a user gives their name in one request to the Claude Messages API and asks "What's my name?" in the next. Unless the application uses a message thread, the second request has to contain the earlier exchange as well as the new question, and every later request has to carry the whole conversation so far. This requirement follows from the API being stateless.